The sales enablement lead at a software reseller, Hannah, avoids uploading improvements to her team's proposal helper during quarter end. She fears each upload goes straight to every account manager in claude.ai.

For an unpinned Plugin her fear is normally correct, and pinning addresses it. In the Plugins API for Claude Enterprise organizations, the served version is the one claude.ai gives to members, and the `BetaPlugin` object carries a boolean called `served_version_pinned`. While it is `false`, a new version normally becomes the served version when it is stored. It turns `true` once the served version has been pinned, which can be done through the Update Plugin endpoint or in claude.ai.

```json
"served_version_pinned": true
```

Before uploading, Hannah checks the field. If it reads `false`, she pins the version her team relies on first.